Anyone searching an agent definition in Claude Managed Agents (beta) for an MCP access token will not find one, and that is by design. The agent states a server's name and URL and stops there. Authentication arrives later, when a session is started with the vault or vaults whose stored credentials cover those server URLs. In the Anthropic Java SDK, the declaration is a `BetaManagedAgentsUrlMcpServerParams` handed to `.addMcpServer(...)` at agent creation, while the credential side is `.addVaultId(vault.id())` on `SessionCreateParams.builder()`.